`option.WithHeader` and `option.WithJSONSet` can be combined on one Anthropic Go SDK request, listed after the params. In this call, the first option overrides the `X-Some-Header` value that the client was created with. The second adds an undocumented field to the request body, locating it with a path in sjson syntax.

```go
client := anthropic.NewClient(
	option.WithHeader("X-Some-Header", "custom_header_info"),
)

// ctx is a context.Context; params is an anthropic.MessageNewParams
client.Messages.New(ctx, params,
	option.WithHeader("X-Some-Header", "some_other_custom_header_info"),
	option.WithJSONSet("some.json.path", map[string]string{"my": "object"}),
)
```